Thinking on Claude Platform does two things for a developer. It lets Claude reason through a problem before answering, and it lets the developer choose how much of that reasoning is visible. The reasoning arrives in thinking blocks in the response. Thinking with tool use is stable on the Claude API, Amazon Bedrock, Claude Platform on AWS, Claude Models on Google Cloud and Microsoft Foundry. Thinking tokens are billed.